So that Claude already understands the framework when the first prompt arrives, the conventions of the Output SDK are loaded automatically in Claude Code. The mechanism that does this loading is a SessionStart hook. It belongs to Output.ai, a workflow development toolkit whose Claude marketplace listing describes the hook together with the plugin's agents and skills.